**No public Internet traffic, no new subprocessors**

Building on AI models without sending traffic over the public Internet, and without adding further subprocessors of users' data, is what Stephen O'Brien said running on Amazon Web Services (AWS) makes possible, because Claude is offered there. O'Brien leads the Product team at Tines. For that company, whose security requirements are strict, Claude's availability in Amazon Bedrock was the factor that settled its choice of model, per Anthropic's case study.